# Code review: a shell credential helper for Claude Desktop on 3P

This script is a credential helper, the executable that Claude Desktop on 3P runs to get an inference token. `corp-broker` stands for the company's own CLI.

```sh
#!/bin/sh
echo "Signing in..."
corp-broker login --client-secret "$1" > ./token.cache
cat ./token.cache
```

**The banner corrupts the token.** Stdout may contain only a bare token or only a JSON object, and for a bare token the whole trimmed stdout becomes the bearer token. Send status text to stderr, which is logged for diagnostics and otherwise ignored.

**The secret arrives as an argument.** Values from `inferenceCredentialHelperArgs` show up in the diagnostic report, and other processes on the device can see them. The helper should fetch the secret itself.

**The cache path is relative.** `./token.cache` resolves against the helper's working directory, which can be an unwritable system folder such as `/` on macOS and Linux or `System32` on Windows. Use a full path.

**Login is always interactive.** Claude Desktop sets `CLAUDE_HELPER_CONTEXT` on each run to `interactive`, `mid-session-refresh`, `scheduled-task`, `setup-test` or `background`. Only `interactive` means that the user started a session and interactive sign-in is acceptable. For the other values, try the silent path (a cached token or a refresh-token grant) and exit non-zero if it fails, instead of waiting for input. Claude Desktop shows the user a non-zero exit as a refresh failure.

```sh
#!/bin/sh
if token=$(corp-broker token --silent); then
  printf '%s' "$token"
  exit 0
fi
if [ "$CLAUDE_HELPER_CONTEXT" != "interactive" ]; then
  echo "silent refresh failed" >&2
  exit 1
fi
token=$(corp-broker login) || exit 1
printf '%s' "$token"
```

Success in the revision always ends with exit code `0`, as Claude Desktop requires.